One item has been stuck in Amara's download queue for days. Her worker at a civil-engineering consultancy requeues anything that fails, and this multi-file Artifact version is refused every time, even though she already asks for the bundled form.

The response is a `422` with the error code `file_set_unavailable` from the Compliance API's Artifact version download, `GET /v1/compliance/apps/code/artifacts/{artifact_id}/versions/{version_id}`. It appears when three things hold together: the request sets `multi_file_format=zip`, the version has more than one file, and one of those files has a path the API cannot export. This request should not be retried.

Amara's worker needs to read the error code and not just the status. It should mark `file_set_unavailable` as final and drop the item from the queue. The endpoint's other `422`, `multi_file_unavailable`, is different: there she adds `multi_file_format=zip` when the error's message says to.